**Q: My Python MCP tutorial client connects fine, but some queries end in `Tool execution failed` and others in `Timeout error`. What should I change?**

Each message has its own remedy in the Python client from the Model Context Protocol (MCP) tutorial.

When you see `Tool execution failed`, verify that the environment variables the tool requires are set.

When you see `Timeout error`, consider raising `read_timeout_seconds` on the `Client`. That is the MCP `Client` class, which the tutorial imports from the `mcp` package, as opposed to the `Anthropic` client that is used to call Claude:

```python
from mcp import Client, MCPError, StdioServerParameters
```